**My project has little `add_user_message()` and `add_assistant_message()` helpers from back when it was a plain chatbot. Can I keep using them unchanged now that I'm adding tools?**

Probably not. Helpers written for plain chat with the Claude API likely support only a single text block per message, and tool use produces more complex content. When Claude decides to call a tool, its assistant message carries multiple blocks, typically a text block plus a tool use block that names the function and its parameters.

Update the helpers so they accept multi-block content. For the assistant side in Python, the stored message needs the full content list:

```python
messages.append({
    "role": "assistant",
    "content": response.content
})
```

Claude doesn't store history between calls, so a helper that keeps only text would leave the tool use block out of the conversation.